Players in a chess coaching app get Claude Fable 5.1 for deep game reviews and Claude Fable 5 for quick tips, often bouncing between them within one session. The developer has set aside a week to handle failed requests at each handoff.

As of 2026-09-03, switching models mid-conversation does not fail a Claude API request, even with earlier `thinking` blocks (the models' stored reasoning) replayed in the history. An upgrade, a downgrade, a round trip back to the first model, and a downgrade combined with an edit to the history all return 200. This holds in both modes of `prefix_mismatch_behavior`, the preserved-thinking setting for changed histories: `"error"` and `"drop_block"`.

Success does not mean that all reasoning was used. Claude Fable 5 cannot read Claude Fable 5.1's blocks, so they are left out of that call. Anthropic's Preserved thinking page carries the current rule.